A hobbyist browsing Anthropic's collection of example skills for Claude on GitHub opens a file expecting a short list of credits. She finds many pages of legal text about free software and wonders why it is there.

The file is THIRD_PARTY_NOTICES.md in the anthropics/skills repository. It sets out attribution notices for third-party software that "may be contained in portions of this product." One listed component is FFmpeg 7.0.2, Copyright (c) 2000-2024 the FFmpeg developers, which appears under the GNU General Public License v3.0 (GPLv3). The file therefore reproduces the full text of that license, headed "Version 3, 29 June 2007" and copyrighted by the Free Software Foundation. The FFmpeg entry also links to the code at https://ffmpeg.org/releases/ffmpeg-7.0.2.tar.xz.